**Finished wiring our VM Scale Set to the Claude API with a managed identity. What's the smoke test, and where should I run it?**

Run it on the Azure resource itself. Have the workload fetch its Microsoft Entra token from the platform's token endpoint (IMDS on a VM Scale Set) and exchange it at `POST /v1/oauth/token`, which is the Workload Identity Federation exchange.

A working setup returns `200` with two things to look for: an `access_token` that begins with `sk-ant-oat01-`, and `expires_in`, a number of seconds.

A rejected exchange returns `401` with an `authentication_error` and the message `Authentication failed`. That response is opaque and says nothing about the cause, so look up the deny reason on the Claude Console's authentication history page.